**Restarting a thread with `model` and `fallbacks` unchanged**

Leaving `model`, `fallbacks` and the other parameters as they were is one of two ways to write the create request that restarts a Claude API message thread (beta) after a fallback model answered. The SDK thread helper takes this approach. If the requested model answers, the API stores the new thread. If a fallback model answers again, repeat the full-conversation create request on the next turn. Sticky routing, which might send later create requests straight to the fallback model, can leave you sending the full conversation every turn.